**Approval page: organization choice and spend cap**

The approval page at `auth.claude.com` decides who pays in Linked billing (Claude Platform OAuth, beta). It offers only the organizations of the Claude account that is signed in, and the one the customer selects is the one billed. The customer signs in if needed, picks the organization and approves. One extra requirement applies until your app is live: the approving person must also set a spend cap for the app.